# Review Notes: A Traceability File for an MCP Standards Track SEP

An author of a hypothetical Model Context Protocol (MCP) proposal, SEP-1234, wants it marked `Final`. The proposal contains three normative statements: a response MUST include `foo`, a peer MUST NOT send `bar` before initialization, and a peer SHOULD include `qux` when available. The author submitted this traceability file, the structured map from requirements to tests, and asked whether the SEP might be exempt altogether.

```yaml
sep: 1234
spec_url: https://modelcontextprotocol.io/specification/draft/section#anchor
requirements:
  - check: sep-1234-foo-present
    text: "MUST include `foo` in the response"
  - check: sep-1234-bar-absent
    text: "MUST NOT send `bar` before initialization"
```

**On exemption.** SEP-2484 (created 2026-03-27) excuses a Standards Track SEP only when it has no observable protocol behavior, as with documentation-only clarifications, schema annotations that leave validation and runtime behavior alone, or security recommendations about implementation hardening rather than wire-level requirements. Observable behavior includes messages on the wire, transport side effects (HTTP status codes, headers, connection lifecycle, OAuth redirects) and, for local transports, process side effects (stdio stream content, exit codes). A new `foo` in a response is visible on the wire, so this proposal is in scope.

**On completeness.** The file skips the SHOULD. Each MUST/MUST NOT and each SHOULD/SHOULD NOT needs either a check or a documented exclusion, so add this row:

```yaml
  - check: sep-1234-qux-present
    text: "SHOULD include `qux` when available"
```

**On status.** SEP-2484 gates the `Accepted → Final` transition. The proposal cannot be marked `Final` until a conformance scenario covering its normative requirements is merged into the conformance repository with this file alongside it.